A drone-mapping assistant on Claude Sonnet 5.6 should offer flight controls only while an aircraft is connected. Today the app rebuilds its tool list at each connect and disconnect, and the whole conversation is reprocessed every time.

Tool definitions render first in a Claude API prompt, so editing the top-level `tools` invalidates the tools, system and messages caches. The alternative is to leave that list alone and send `tool_addition` and `tool_removal` blocks in a system message inside `messages`, after the cached prefix. The conversation gains or loses the flight tools and the prompt cache survives.

Either beta header enables the blocks: `mid-conversation-tool-changes-2026-07-01` or `inline-tools-2026-09-15`. Supported models are Claude Opus 4.8, 5, 5.5 and 5.6, Fable 5, 5.1 and 5.2, Mythos 5, 5.1 and 5.2, Sonnet 5.5 and 5.6, and Haiku 5.5. Claude Sonnet 5 does not support them.